A firm owner evaluating software worries that an AI prep tool will start telling her clients' advisors when people should claim retirement benefits. Anthropic's Claude for Financial Advisors plugin includes a fictional sample of `/pre-meeting` output, `miller-demo.md`, that shows how this question is handled. In it, the made-up client Jordan Miller turns 62 in March, and the prep doc anticipates the question "Should we take Social Security at 62?" The sample recommends no claiming age. It says that claiming age is worth modelling in the planning software, including how long either spouse expects to keep working. That matches the division of work the plugin's README describes: Claude gathers, organizes, summarizes, compares and presents information, while the advisor exercises judgment, makes the recommendation and gives the advice. The plugin offers educational and operational support, not investment, legal, or tax advice.